The **PR Steward** row in **Organization settings > Usage**, under **Services**, is where a Claude organization changes the monthly limit for Claude Code's PR Steward, the feature that pushes fixes to GitHub pull requests. That row appears only after PR Steward has been turned on for the first time. Two other limits belong to individual repositories: the spend cap and the repository's monthly spend limit. Both are changed in the repository's **Edit** dialog on the **Claude Ship** page.